A trade journalist on deadline needs an on-record remark from someone inside a data company explaining what they liked about the AI model they adopted.

Anthropic's case study on Snowflake supplies one from Arun Agarwal, Lead Product Marketing Manager for Cortex AI at Snowflake. Cortex AI is the platform Snowflake's customers can use to interact with their data. Agarwal said: "Anthropic's Claude models are raising the industry bar for intelligence." He then named a specific model: "Claude 3.5 Sonnet impressed us with its advanced reasoning capabilities, strong knowledge retention, and high coding proficiency — giving us confidence in its ability to power enterprise-grade applications for our customers." The journalist should attribute the three qualities to Claude 3.5 Sonnet and to Agarwal's assessment, given in the context of Snowflake integrating Claude into Cortex Analyst after evaluating multiple AI models.